`refresh_token_expires_in` reports, in seconds, the lifetime of the new refresh token returned by a Claude Platform Linked billing (beta) refresh. Its companion `expires_in` does the same for the new access token. The refresh token has a hard ceiling of 1 year, measured from the code exchange that took place when the customer was linked. Each refresh hands out a new refresh token, yet none of them pushes that deadline back. Link the customer again before the refresh token expires.